**Q: I heard the Operations plugin can't be personalized until I write a config file. Is that so?**

No. If the information isn't configured, the Operations plugin from Anthropic's anthropics/knowledge-work-plugins repository asks you for it interactively. To set it in advance, create a local settings file at `operations/.claude/settings.local.json`. The template has six keys: `company`, `team`, `reportingCadence`, `approvalChain`, `complianceFrameworks` and `fiscalYearStart`.

```json
{
  "company": "Your Company",
  "team": "Operations",
  "reportingCadence": "weekly",
  "approvalChain": ["Manager", "Director", "VP"],
  "complianceFrameworks": ["SOC 2", "ISO 27001"],
  "fiscalYearStart": "January"
}
```

In this template, `approvalChain` and `complianceFrameworks` hold lists, and the other four keys hold strings.